A DevOps assistant on the Claude API has weeks-long incident threads whose opening message includes a runbook anyone can edit, which engineers would not expect Claude to trust. The developer wants safer handling of updates without losing the reasoning built up so far.

One option leaves the history alone. Keep the opening message and `system` exactly as last sent, and append each new runbook version as a `tool_use` / `tool_result` pair. This keeps the `thinking` produced since those parts last changed. The cost is that the old text stays where Claude reads it as an instruction.

If the opening message or `system` changed earlier in the thread, also send `"drop_block"`, which drops invalid thinking blocks so requests keep succeeding. It needs `adaptive` thinking and is sent with the `thinking-binding-controls-2026-08-01` beta:

```json
{"thinking": {"type": "adaptive",
  "block_binding": {"prefix_mismatch_behavior": "drop_block"}}}
```